A venture capital fund that wants to connect its portfolio companies with Claude, and that is actively investing in founders building on AI, is invited by Anthropic to submit an application. The partners Anthropic works with in this way are firms whose investments go to fast-growing, AI-native startups. The arrangement is called the Anthropic VC Partner Program.